While filling in a configuration template for a TypeScript chatbot, Hanna reaches a blank asking where in Google Cloud the Claude requests should go. She isn't sure whether the field can stay empty.

It can. The bot uses `@anthropic-ai/google-cloud-sdk`, the SDK for Claude Models on Google Cloud (Anthropic managed), and its `AnthropicGoogleCloud` client has a `location` option for the GCP location. The option is optional, and when nothing is given the client uses `global`. So this client runs with the location `global`:

```ts
const client = new AnthropicGoogleCloud({
  project: 'my-gcp-project',
  workspaceId: 'wrkspc_...',
});
```

If Hanna later wants a different GCP location, she can pass `location` to the constructor or set the environment variable `ANTHROPIC_GOOGLE_CLOUD_LOCATION`. The location, along with `project` and `workspaceId`, determines the derived base URL.